**Finding out what a Claude Code mod can use**

An author who needs to know which events a Claude Code mod can hook, which mods API methods it can call, or which props it can use has two copies of the type declarations to read. The one Claude Code writes into the mod's own directory matches the version being run. The public one may be ahead of or behind that version, and it lives on GitHub in `anthropics/claude-code` at `mods/types/claude-code.d.ts`. To learn an entry's purpose, read the comment directly above it.